**Q: Same `effort` values on all Claude models? I want one config shared across Opus, Sonnet and Haiku.**

No, the range isn't the same across models. `effort` is the Claude API parameter that scales how many thinking and tool-use tokens a model spends. According to the Claude Cookbook's cost optimization guide (August 9, 2026), Opus and Sonnet accept `low` through `max`, with levels that include `low`, `medium`, `high`, `xhigh` and `max`. Haiku 4.5 doesn't take an `effort` parameter at all.

A shared configuration therefore needs a per-model exception: set a level for Opus and Sonnet, and leave the parameter out for Haiku 4.5. For any other model, check the effort levels chart, which lists what each model supports.